**What MCP tunnel setup writes to `data/` on Docker Compose**

The setup component of a Claude Enterprise MCP tunnel, run on Docker Compose from the install's deployment directory, writes two things to `data/`: its certificate authority (CA) and the proxy's server certificate. If a CA is already there, setup keeps it. That matters when setup is rerun to correct a tunnel domain or ID, a procedure that research preview tunnels can use from release 3.0.0. The log of a successful run ends with `init completed successfully`.